Log filtering is most of Yuki's job as a site reliability engineer, and she is testing a prompt that has Claude write regular expressions to match error lines. She currently pastes each pattern into a scratch script to see whether it loads, which is slow across a full test dataset.

Code-based grading handles this inside the prompt evaluation. A code grader scores each output by checking its syntax programmatically, and for regex it relies on Python's `re` module:

```python
import re

def validate_regex(text):
    try:
        re.compile(text.strip())
        return 10
    except re.error:
        return 0
```

The text is stripped of surrounding whitespace and passed to `re.compile()`. A pattern that compiles scores 10, and one that raises `re.error` scores 0. Yuki applies this function to the test cases that expect a regular expression. Whether a pattern actually fits the task is judged by a model grader.